An agent in Claude Managed Agents lists its MCP servers without any authentication details. In the Go SDK's `Beta` namespace, the declaration on `anthropic.BetaAgentNewParams` looks like this:

```go
MCPServers: []anthropic.BetaManagedAgentsURLMCPServerParams{{
    Name: "github",
    URL:  "https://api.githubcopilot.com/mcp/",
}},
```

The credentials for that URL are stored separately in a vault, which is a credential store, and it is the session that brings the vault in. To supply them, list the vault's ID in the `VaultIDs` field of `anthropic.BetaSessionNewParams`:

```go
VaultIDs: []string{vault.ID},
```